Every skill in Claude's Small Business plugin can draw on saved context about the business it is working for. That context is gathered and stored by one setup skill, which puts questions to the user about the business and assists with connecting tools across all connectors. Its name is `smb-onboard`. Like the plugin's other skills, it can be picked from the list that appears after typing `/` in the chat bar.